Presentation appears as a key assertion for only two of the eight account types tabulated for SOX 404 work: equity and financial close/reporting. Both carry the same three assertions in a different order. Equity is listed with completeness first, then accuracy and presentation, while financial close/reporting leads with presentation, followed by accuracy and completeness. The table is part of the `audit-support` skill in Anthropic's finance plugin.